`client.Messages.Batches.ResultsStreaming` reads the results of a message batch in the Anthropic Go SDK. It takes a context, the batch ID as a string, and an `anthropic.MessageBatchResultsParams` value, then sends GET /v1/messages/batches/{message_batch_id}/results. Unlike the other batch methods, it does not return a result-and-error pair. Its single return value is a `*jsonl.Stream[anthropic.MessageBatchIndividualResponse]`.

```go
// Signature
client.Messages.Batches.ResultsStreaming(ctx context.Context, messageBatchID string, query anthropic.MessageBatchResultsParams) *jsonl.Stream[anthropic.MessageBatchIndividualResponse]
```